A user may type a new question while a Claude Messages API turn is still in progress, with client tools to answer and a server tool like web search not yet run. Attaching the question after the `tool_result` blocks is rejected, since it would close Claude's turn with the server tool pending. Keep continuing the turn, and later send the question as its own user message in the same `messages` list. The moment to send it is when `stop_reason` is something other than `tool_use` or `pause_turn`.